`tools` and `allowed_tools` are two Claude Agent SDK settings with different jobs, as the Scheduled Repository Reviewer recipe in the Claude Cookbooks explains. `tools` decides which built-in tools exist for the agent. `allowed_tools` decides which tools run without prompting. The recipe restricts both settings to `Read`, `Glob` and `Grep`, and the result is an agent that has no write tool.